**New to the Claude API. A teammate told me to "cache the system prompt" in our plain HTTP integration, since one big prompt is shared by all requests. What does the JSON look like?**

Your teammate means prompt caching, which you request with a field named `cache_control`. Write `system` as an array of text blocks, put the large shared prompt in a block's `text`, and add `"cache_control": {"type": "ephemeral"}` to that same block. The user turn follows in `messages` as usual. A full Messages API request to `claude-opus-5-6`:

```bash
curl https://api.anthropic.com/v1/messages \
  -H "Content-Type: application/json" \
  -H "x-api-key: $ANTHROPIC_API_KEY" \
  -H "anthropic-version: 2026-10-21" \
  -d '{
    "model": "claude-opus-5-6",
    "max_tokens": 16000,
    "system": [
      {"type": "text", "text": "<large shared prompt...>", "cache_control": {"type": "ephemeral"}}
    ],
    "messages": [{"role": "user", "content": "Summarize the key points"}]
  }'
```

Replace the placeholder with your real prompt text, and keep `cache_control` next to `type` and `text` inside the block.